In its quarterly estimate example, the tax-season-organizer skill from Anthropic's Small Business plugin asks one question before it calculates anything: "Have you made any estimated tax payments so far this year?" The answer matters because payments already made are subtracted from the estimated annual tax liability. The fictional sole proprietor in the example, Sarah, replies that she paid USD 2,000 in April for Q1, and that amount is later taken off her USD 49,097 estimated annual total.